"How many more tries should a failed download get, and how will I see them happen?" A backend developer at a podcast studio asks this while wiring up a job that copies Zoom interview recordings into the studio's own storage.

He can start from the values in the Recording Download Pipeline guide, part of the partner-built Zoom plugin in the anthropics/knowledge-work-plugins repository. Its example retries downloads with the Node.js package `async-retry` and passes it four numeric options: `retries: 3`, `factor: 2`, `minTimeout: 1000` and `maxTimeout: 10000`. For visibility, the example adds an `onRetry` callback, which receives the error and the attempt number and logs both the number and the error's message. The options object looks like this:

```javascript
{
  retries: 3,
  factor: 2,
  minTimeout: 1000,
  maxTimeout: 10000,
  onRetry: (error, attempt) => {
    console.log(`Retry attempt ${attempt}: ${error.message}`);
  }
}
```